**Decision guide: which module of "Claude with Google Cloud's Vertex AI" fits your question?**

Four modules of the Claude Academy course "Claude with Google Cloud's Vertex AI" answer four different needs. Match your situation to one of the cases below.

**You want to measure how well a prompt performs.** Go to the Prompt evaluation module. It walks through a typical eval (evaluation) workflow, generating test datasets and running the eval, and it has separate lessons on model-based grading and code-based grading.

**You want to improve the wording of a prompt.** Choose Prompt engineering techniques, the module directly after Prompt evaluation. It teaches four techniques: being clear and direct, being specific, structuring a prompt with XML tags, and providing examples.

**You want to build a retrieval pipeline.** The Retrieval Augmented Generation (RAG) module is the match. It starts with text chunking strategies and text embeddings, presents the full RAG flow and then its implementation, and continues with BM25 lexical search, a multi-index RAG pipeline, reranking results and contextual retrieval.

**You want to learn a specific Claude capability.** Look in Features of Claude, which has lessons on extended thinking, image support and citations. Prompt caching receives three lessons there: "Prompt caching", "Rules of prompt caching" and "Prompt caching in action".

Two placements are easy to confuse. Citations is a lesson in Features of Claude and is not among the lesson titles of the RAG module. Grading methods belong to Prompt evaluation, while providing examples belongs to Prompt engineering techniques.